An engineering manager, Lucía, notices a pattern. Whenever a build script hits a restriction, one developer edits his own Claude Code settings, switches off the limits on Claude's shell commands, and forgets to switch them back on.

Those limits are Bash sandboxing, in which the operating system controls where Claude's shell commands can write and which websites and servers they can reach. Her administrator can set the on switch in managed settings:

```json
{
  "sandbox": {
    "enabled": true
  }
}
```

With `sandbox.enabled` set to `true` there, Claude Code turns on Bash sandboxing and uses the managed value over any value a developer sets. The developer's own `false` no longer takes effect.

This key settles whether sandboxing is on, but gaps remain. Some tools and commands still run unsandboxed, and developers can exclude more commands with the `excludedCommands` key.